Compaction triggers of 150,000, 90,000, and 50,000 tokens produced per-request costs of $0.00605 USD, $0.00181 USD, and $0.00166 USD on Claude Haiku 5.5 in Anthropic's October 21, 2026 Messages API test. A trigger is the prompt size at which the conversation gets summarized, and the costs cover the request after the first compaction through the last compaction. Had every prompt been billed at the prices for prompts up to 100,000 tokens, the 150,000-token default would have cost $0.00206 USD per request, and moving to 90,000 would have saved 12%.